The `daily-production-report` skill in Anthropic's Claude for Manufacturing plugin blocks breakdown diagnosis records that lack the `safety_flagged` field, but it leaves downtime rows from the MES or historian export exactly as they are. Those rows are not contract records, meaning they do not fall under the contract that governs `breakdown-diagnosis` output. They never carry `safety_flagged`, so its absence there means nothing, and blocking them would empty the report.